After a hackathon, an engineering manager named Dele suspects that his Anthropic organization has collected several abandoned add-ons. He wants to see everything registered and then remove the ones that nobody needs.

Two methods on `client.organization.plugins` in the Anthropic TypeScript SDK handle this cleanup of organization plugins. `list({ ...params })` sends GET /v1/organizations/plugins and returns a `PluginsPageCursor`. Once Dele has picked a plugin to drop, `delete(pluginID)` sends DELETE /v1/organizations/plugins/{plugin_id} and returns a `DeletedPlugin`.

```ts
const plugins = await client.organization.plugins.list({ ...params });
const deleted = await client.organization.plugins.delete(pluginID);
```

The `client` variable is the SDK client. Note the difference in arguments: `list` takes a params object, while `delete` takes only the plugin ID.